`IZoomVideoSDKDelegate`, the session callback interface in the Zoom Video SDK for Linux, declares five live transcription callbacks in the API reference of the partner-built Zoom plugin (anthropics/knowledge-work-plugins). One takes a status, and one takes message text with a user and an operation type. Two take an `ILiveTranscriptionMessageInfo*`. The error callback takes the spoken language and the transcript language.

```cpp
virtual void onLiveTranscriptionStatus(ZoomVideoSDKLiveTranscriptionStatus status) = 0;
virtual void onLiveTranscriptionMsgReceived(const zchar_t* ltMsg,
                                           IZoomVideoSDKUser* pUser,
                                           ZoomVideoSDKLiveTranscriptionOperationType type) = 0;
virtual void onLiveTranscriptionMsgInfoReceived(ILiveTranscriptionMessageInfo* messageInfo) = 0;
virtual void onLiveTranscriptionMsgError(ILiveTranscriptionLanguage* spokenLanguage,
                                        ILiveTranscriptionLanguage* transcriptLanguage) = 0;
virtual void onOriginalLanguageMsgReceived(ILiveTranscriptionMessageInfo* messageInfo) = 0;
```